**Could you list the steps for checking one signature line on an Access Transparency log checkpoint?**

For the transparency log (beta), there are three:

1. Base64-decode the value that ends the signature line.
2. Look up its first 4 bytes among the `log_keys[].key_hash` values from `GET /v1/compliance/transparency_log/keys` to select the key.
3. Verify the leftover bytes as the signature over the note body, using that key's `algorithm`.

The note body is all the bytes ahead of the blank line, and its final newline counts. In Python, with `raw` holding the checkpoint bytes and `sig_line` holding one signature line:

```python
import base64

body = raw[: raw.index(b"\n\n") + 1]  # keeps the trailing newline
blob = base64.b64decode(sig_line.split()[-1])
key_hash, signature = blob[:4].hex(), blob[4:]
```